A technical writer is preparing an onboarding talk on the history of the Model Context Protocol (MCP). A colleague asks why anyone needed a formal process for optional add-ons to the protocol, when developers could simply have written them.

The reasoning is recorded in SEP-2133, "Extensions", created on 2025-01-21 and since finalized. At the time of that proposal, MCP lacked any form of guidance on how extensions were to be proposed or adopted. Without a process, several questions had no clear answer: how extensions were governed, what was expected of implementations, and how extensions should be referenced in the specification.

SEP-2133 responded with a lightweight framework, including a governance model and a presentation structure, for optional MCP extensions. The writer can present it as the accepted design of that time and point listeners to the current MCP specification and its changelog for today's requirements.